The Batch API on Claude Platform bills requests at 50% off. For Claude Fable 5.1 that reduction covers both directions of traffic, the tokens sent in and the tokens generated. Starting from base prices of $10 per million input tokens and $50 per million output tokens, batch requests to Claude Fable 5.1 work out to $5 and $25 per million respectively.